In the `anthropics/commerce-agents` reference, each role (shopping or merchant) has a `backend.py` and a `tools/registry.py` that implement its tool pattern: one method per system, typed results, and nothing that charges. This pattern is the replacement for thin tools whose results are passed through as they come. The commerce-builder plugin's `/review-commerce-agent` command lists it in its conversion table for agents found with such thin tools, and points to the commerce-architecture skill, which covers it.